**$75.00, $78.75 and $81.00**

The shopper needs one instruction and one price: apply the 25% discount before the $15 coupon, and pay $81.00 for the $120 jacket with 8% tax. Getting there takes a comparison, since discount first yields $75.00 and coupon first yields $78.75. Claude Opus 5.6, called through the Messages API, does the comparison in one block and states the result in another. The comparison belongs to the thinking block, which comes ahead of the text block containing the answer.